When a user wants a blog post drafted, a new post created, a page edited, content published or media managed on WordPress, the Wordpress MCP plugin in the Claude marketplace has a component meant for the job. The same component is listed for a request such as "update my WordPress site". It works through the MCP Adapter to manage WordPress content, and its name is `wp-content`.